**Q: I maintain a switch over API error codes in our Java service. Which codes showed up in the SDK between 3.24 and 3.26 that I should add cases for?**

Four codes arrived across three releases of the Anthropic Java SDK:

- 3.24.0 (2026-12-16) added `organization_mcp_servers_disabled` and `organization_media_urls_disabled`.
- 3.25.0 (2026-12-18) added `schema_compilation_rate_limit_exceeded`.
- 3.26.0 (2026-12-21) added `cmek_not_approved`, specifically for message creation.

Moving to 3.26.0 or later brings in all four. If you're on 3.24.0, you have only the two organization codes, and 3.25.0 adds the schema compilation code but not `cmek_not_approved`.